The `expires_in` field of an OAuth token endpoint's reply affects whether a self-hosted Claude Managed Agents server stores a short-lived model gateway token under the `oauth_exchange` supplier. If the field is absent and the token itself has no `exp` claim either, the server doesn't store the token. The token is still sent to the gateway, but the server asks for another one on every model call.